To cut off an invited person's access to a Claude artifact immediately, remove them, and the change takes effect right away. The same place lets you adjust their access level instead, or check when a still-pending invitation will expire. Open the artifact's Share menu and look for the people you invited through beta email invitations under the heading "Invited from outside your organization."